Searching public registries for an Anthropic bucket module has turned up nothing useful for an engineer at a video-captioning service, which plans to keep its broadcasters' retained Claude prompts in its own Google Cloud storage.

For Enterprise Frontier Safeguards (EFS) on Claude models on Google Cloud (Google managed), a beta known on Google Cloud as Preview, the Terraform module arrives from the Anthropic account team once the organization is approved as an EFS platform. Unpack it like this:

```bash
mkdir module && tar -xf download.tar -C module
```

Then check the files the way `module/cms-setup/README.md` describes.

While waiting for approval, the engineer can get the tools ready: Terraform 1.9 or later, the gcloud CLI signed in with `gcloud auth login`, the `ant` CLI and `jq`.